When stakes are high, Thomson Reuters wants AI outputs that professionals find transparent, verifiable and defensible. To get there, it combines three ingredients: grounding in authoritative content, shaping by deep domain expertise, and direct embedding into the workflows professionals use. Anthropic's July 2026 article on the company recorded the label Thomson Reuters uses for this approach, which is Fiduciary-Grade AI™.